After a successful lookup of one skill version on the Claude API, the caller receives JSON with HTTP status 200. In the example response, `type` is "skill_version", `skill_id` is "skill_01JAbcdefghijklmnopqrstuvw", and `created_at` is the timestamp "2024-10-30T23:58:27.427722Z"; the body also includes `id`, `name` and `description`. That payload is a `SkillVersion` object, the return value of the Get Skill Version endpoint at `GET /v1/skills/{skill_id}/versions/{version}`.